**Q: `continuousAccessEvaluation` is on for our local Microsoft 365 connector, yet a revoked user on an older laptop kept access for a while. Why?**

Check which Claude Desktop version that laptop runs. The `continuousAccessEvaluation` field, which controls how long the connector's Microsoft Graph tokens live and how quickly you can revoke them, requires Claude Desktop 1.49585.0 or later.

An earlier version of Claude Desktop on 3P ignores the field and requests standard one-hour tokens. On such a device, revoking the user in Entra has no effect until the token already in use expires. On 1.49585.0 or later with the field at `enabled`, tokens stop working within minutes of revocation.